The developer-experience team at a bike-sharing operator has a goal for the quarter: no more clicking through admin screens to decide which code Claude can work on from Slack. They intend to move every team's GitHub grants into one automated pipeline.

The Claude Tag API, in beta for Claude Enterprise organizations only, suits most of this work. It reads and replaces the repository lists of a Claude Tag Bundle, the object that gives Claude access to repositories wherever it is attached in Slack. Changing the lists takes an Enterprise Admin API key with the `write:claude_tag` scope.

Full automation may still be out of reach. Some Bundles change only in claude.ai, and the API can't modify them. For each of those, someone has to open claude.ai and make the edit there. The team's plan should keep a manual step for such Bundles and leave them out of the pipeline's updates.